**On our Claude Code self-hosted runners, resumed sessions with nothing to run get released at our short idle limit. Can they follow the startup timeout instead?**

Yes, on Claude Code v2.1.337 or later. Set this environment-only variable on the runner:

```
CLAUDE_CODE_DISABLE_BOOT_IDLE_REPORT=1
```

The runner then uses the `--startup-timeout-min` limit, rather than a shorter `--release-idle-session-min` limit, to release a resumed session that has nothing to run.

Check your monitoring before you enable it, because the `ready_idle_sessions` metric stays at `0` while the variable is `1`. It's unset by default. Self-hosted environments are in public beta on Team and Enterprise plans.